**Does heavy uploading through Claude's Files API reduce how many Messages API requests I can send?**

No, the two are metered apart. Files API requests have their own per-organization limit, separate from the Messages API limits on requests, input tokens, and output tokens per minute. The competition to watch is inside the Files API itself. Upload, list, retrieve, download, and delete operations all share that single limit, so a large upload job uses the same allowance as another service that is listing or downloading files. Because the limit applies to the whole organization, add up all five operation types across your applications when you pace the job.